**Ways to set up a tool session against MCP servers**

Settings for testing Model Context Protocol (MCP) servers with `@modelcontextprotocol/inspector` can come from files, from command-line flags that each client defines for itself, or from environment variables. The files are of two kinds that should not be confused: catalog files and config files. This is how the MCP Inspector is configured. For example, two client flags point it at a remote HTTP server:

```bash
npx @modelcontextprotocol/inspector --server-url https://api.example.com/mcp --transport http
```

The launcher itself owns only the mode flag (`--web`, `--cli`, or `--tui`) and `-h` / `--help`.